**Claude Mythos availability through a Google Cloud project**

Claude Mythos appears in three versions on Claude Models on Google Cloud (Anthropic managed): Claude Mythos 5.2 (`claude-mythos-5-2`), Claude Mythos 5.1 (`claude-mythos-5-1`) and Claude Mythos 5 (`claude-mythos-5`). All three have limited availability. If your Anthropic organization lacks access to a model, whether a Mythos version or any other, a request for it returns HTTP 404 with the error type `not_found_error`.